**Navigation and redirects in an embedded site**

Navigation for a website embedded in an MCP App in Claude is confined to the site's own `<iframe>`. The site can navigate that frame and submit forms to its own origin, but it can't navigate the Claude page. Redirects in the frame have an added condition: the destination must be an origin that Claude allows, and so must each origin that the redirect passes through. Claude reports the origins it allowed for a view in `app.getHostCapabilities()?.sandbox?.csp?.frameDomains`.